The self-hosted Docker sandbox demo in Anthropic's claude-quickstarts repository exposes nothing to the internet. Work reaches the host because the poller, `ant beta:worker poll`, long-polls the API for sessions waiting in the self-hosted environment. When it claims one, the poller's `--on-work` script starts a short-lived Docker container that runs the managed-agent session on the user's own hardware.